A separate cache breakpoint for the upper part of a custom system prompt arrived in Claude Code 2.1.334. It applies on Bedrock, Agent Platform, Foundry or gateways, and also wherever experimental betas are turned off. The part that gets the breakpoint is everything above a marker line in the `--system-prompt` text, and that line reads `__SYSTEM_PROMPT_DYNAMIC_BOUNDARY__`.